Plain letters and digits typed in the `Other` row of a Claude Code question land in the row itself, so they make poor choices for a one-press cancel key in vim mode. A Ctrl or Alt combination does reach the keybinding system. Saving the following to `~/.claude/keybindings.json` makes Ctrl+Q close a single-select question from that row, though not a multi-select one and not in screen reader mode:

```json
{"bindings": [{"context": "Select", "bindings": {"ctrl+q": "select:cancel"}}]}
```

The action being bound is `select:cancel`, in the `Select` context.